**Converting a dollar figure from a form field into a valid cap**

A user who types 20.00 into a spending-limit field means twenty dollars, but Claude Managed Agents (beta) expects that figure in cents, as `"2000"`. Passing decimal text such as `"25.00"` straight through produces a 400 error. Validate two more things before sending: the number must be above zero, so neither zero nor a negative value passes, and US dollars are the only supported currency. These rules govern the `amount` and `currency` fields of `max_list_cost` in the `budget` object, where `currency` is always `USD`.